**What does the Nimbus Land plugin actually do once I have it?**

Nimbus Land is a plugin listed on the Claude marketplace, and its job is getting your work online. According to its listing, you say "Deploy this to Nimbus Land" and Claude puts your artifact, page or project online. The listing describes three further steps that come after the deploy itself: Claude checks what it put online, debugs it and configures it. An artifact, a single page and a whole project are all named as things that this one request can deploy.